**Q: My system prompt tells Claude to answer with one letter. Can I write the reply straight to the database?**

Validate it first. A prefill (your own `assistant` message placed last in `messages`) fixes how a reply begins, but a system prompt instruction offers no such guarantee. For a multiple-choice reply from the Claude Messages API, locate the block whose `type` is `text`, trim the whitespace, and confirm that the value is `A`, `B`, or `C`. In Python, with `message` as the result of `messages.create`:

```python
answer = next(
    (block.text.strip() for block in message.content if block.type == "text"), None
)
if answer not in ("A", "B", "C"):
    raise ValueError(f"Unexpected answer: {answer}")
```

The `None` default means that a response with no `text` block also fails the check.